**Practice problems: pick the deployment pattern (Claude Managed Agents, self-hosted, beta)**

A self-hosted worker deployment comes down to two decisions. The worker claims work either always-on or from webhooks, and sessions run either in process or in a sandbox per session. Name the pattern that fits each case.

**Problem 1.** A host may open outbound HTTPS connections, and its owners don't want to publish an endpoint.

*Answer:* Always-on. A long-running process polls the queue over outbound HTTPS, and Anthropic needs no route in. The price is a poller that keeps running while idle.

**Problem 2.** Each data-analysis session should begin on a clean filesystem and have its own resource limits.

*Answer:* Sandbox per session. A poller starts a new sandbox for every session it claims, which also allows network controls per session. In-process execution doesn't fit, because the claiming worker would run tool calls in a single shared working directory.

**Problem 3.** A Go team wants no idle poller and already runs a server that Anthropic can reach.

*Answer:* Webhook-triggered, using the Go SDK worker. The handler is woken by `session.status_run_started` and starts polling then. Python and TypeScript workers can do the same; the `ant` CLI worker cannot.

**Problem 4.** A developer finished the self-hosted sandboxes quickstart and changed nothing. What is running?

*Answer:* Always-on plus in process. One `ant` CLI worker polls without pause, and all sessions execute in that one process.